**`cwd`, `workspace.current_dir` and `workspace.project_dir`**

`cwd` and `workspace.current_dir` appear in the JSON that a Claude Code status line script reads from stdin, and both carry the same value: the current working directory. `workspace.current_dir` is the preferred one because it is consistent with `workspace.project_dir`. That third field records the directory where Claude Code was launched, and it may differ from `cwd` if the working directory changes during a session.

```json
{
  "cwd": "/current/working/directory",
  "workspace": {
    "current_dir": "/current/working/directory",
    "project_dir": "/original/project/directory"
  }
}
```